**`BetaAnalyticsToolActions` and `BetaAnalyticsToolActionCounts`**

`BetaAnalyticsToolActions` is an object in the Claude platform's beta organization Analytics API that holds per-tool accepted and rejected counts for Claude Code file modification tools. `BetaAnalyticsToolActionCounts` holds those counts for a single Claude Code tool type. Its `accepted_count` field is the number of tool proposals accepted, and its `rejected_count` field is the number of tool proposals rejected.

```
BetaAnalyticsToolActionCounts object
  accepted_count: number
  rejected_count: number
```